**Q: `ApiKey` or `APIKey`? How are new public names capitalized in anthropic-sdk-ruby?**

`APIKey`. REVIEW.md, the code review instructions in anthropics/anthropic-sdk-ruby (the Anthropic SDK for Ruby), sets two casing rules for new hand-written public names, parameters and options in PascalCase and camelCase:

- An initialism must be in capitals, as in `APIKey` and `UserID`, unless it starts a camelCase name.
- A product name that isn't an initialism must keep its capitals, as in `GitLab`.

Reviewers report a word in the wrong case as Important. Two situations are exempt: the name overrides or implements an existing one, or it is the same option on another client.